An operations manager who owns one of her company's policies gets a note from legal that says only to revise it after a rule change. She can't tell which part to touch or what to add.

Claude is instructed not to write notes like that when running `policy-diff`, a skill in the regulatory-legal plugin from Anthropic's claude-for-legal repository. The skill compares a changed regulation with the company's indexed policies, and each comparison block has a "Change needed" field that must be specific. The template spells out the standard:

```markdown
**Change needed:** [specific — "add a paragraph on X" not "update the policy"]
```

So the entry names the actual edit, such as a paragraph on a stated topic, and sits beside the quoted policy excerpt and the policy owner's name. The skill identifies what needs updating; it does not draft the policy update itself.